**`max_tokens` and other stop reasons with an unfinished server call**

A `stop_reason` such as `max_tokens` needs its own handling in a Claude Messages API conversation that uses async tools, the feature that lets a slow custom call receive its result later. If the response has a `server_tool_use` or `mcp_tool_use` block with no result, and `stop_reason` is neither `pause_turn` nor `tool_use`, leave that response out of `messages`. The block counts as having no result when no later block in the response uses its `id` as `tool_use_id`.